`review-responses/` is the bucket prefix for answers to Safety Cases, the possible-misuse reports of Enterprise Frontier Safeguards (EFS) on Amazon Bedrock. The bucket holder saves a JSON file there as `review-responses/CASE_ID.json`, replacing `CASE_ID` with the Case's ID, within 7 calendar days of the Case's arrival.

```json
{
  "schema_version": 1,
  "case_id": "<id from the Case file>",
  "submitted_at": "2026-12-17T19:12:40Z",
  "determination": "no_violation",
  "policy_categories": [],
  "verdicts": []
}
```

These six fields are the complete set, and a response containing any other field is dropped.